`deploymentMode` is a Claude Desktop key that an administrator can set in a managed profile to restrict a device to one deployment mode. On Claude Desktop 4.16336.0 or later, setting it to `1p` stops the Claude API account sign-in on devices that use standard Claude Desktop. That sign-in is the **Use your Claude API account** screen, where a user can otherwise click **Sign in with Claude Console** or enter an API key without administrator setup.